Whether an application can require a tool call while thinking is on comes down to the mode and the model. Claude Haiku 4.5 offers only manual extended thinking, so with thinking enabled it cannot be forced: that mode takes just the default `{"type": "auto"}` or `{"type": "none"}`. Adaptive thinking does accept forced tool use on the Claude API, but some models are excluded, so the target model needs checking against Anthropic's list of exceptions. The request parameter these rules apply to is `tool_choice`.